**Runbook: nightly Batches job on Claude Mythos 5.1 fails at the token-counting step**

*Symptom.* The job that sizes its Claude API requests with `count_tokens` before submitting them through Batches logs a 400:

```
tool_choice: type "tool" and "any" are not supported for this model.
```

*Meaning.* The `tool_choice` parameter controls whether Claude uses tools, and the types `any` and `tool` force a call. The request forced one on a model that refuses forcing.

*Step 1: check the model.* Only `auto` and `none` work on Claude Fable 5.2, Claude Mythos 5.2, Claude Fable 5.1, Claude Mythos 5.1, Claude Opus 5.6, Claude Opus 5.5, Claude Sonnet 5.6 and Claude Sonnet 5.5. If a neighbouring job sends the same `tool_choice` without trouble, see whether it runs Claude Fable 5 or Claude Opus 5. Those two accept `{"type": "any"}` and `{"type": "tool", "name": ...}`, as the restriction belongs to particular models and is not API-wide.

*Step 2: do not skip the count and submit anyway.* Batches applies the same rejection as `count_tokens`, so the requests would fail there as well.

*Step 3: find out what the forced tool was for.*

- The job runs the tool, such as a catalogue lookup whose result Claude needs: switch to `{"type": "auto"}` and name the tool in the prompt. A call is no longer certain, so the results handler has to detect responses without one and resubmit them.
- The job never runs the tool and only reads its arguments as JSON: drop the forced call and use structured outputs, configured through `output_config.format`.

*Step 4: rerun.* Send the edited request to `count_tokens` first, then submit the batch.